**Our team keeps hearing about Claude Code dynamic workflows, but what kinds of jobs are they good for? Some concrete examples would help.**

Look for a task with three traits: many pieces, real judgment on each piece, and a verification step. Dynamic workflows, in which Claude writes an orchestration script that spawns subagents in parallel or in stages, fit that shape. One example is fact-checking a report, such as a draft investor update, against its source documents with parallel verifier and skeptic subagents. The same shape appears in document audits, content migrations, research synthesis and triage queues. Budget for it, because the many subagents use substantially more tokens than one agent would.